An infrastructure lead named Tomás hears that a customer's draft contract would let the customer block any new hosting provider and show up for inspections with little warning. He asks the legal team whether the company can live with that.

Anthropic's claude-for-legal repository has a privacy-legal plugin whose dpa-review skill flags both clauses when the company is the processor, meaning the customer has sent its Data Processing Agreement. A subprocessor approval right, or veto, is a risk because the processor couldn't add infrastructure without customer-by-customer approval. On-site audits on short notice are flagged as unworkable at scale. For each clause the skill tells Claude to apply the team's playbook, the set of positions stored in the plugin's config CLAUDE.md: the position on subprocessor changes for the veto, and the position on audit rights for the on-site audit.